The baseline scan is the deep first scan that Claude Security runs on a new Project, the group of repositories being watched. After the user clicks "Create project", Claude reads the code, writes a threat model, and performs this scan. Depending on the size of the repositories, it may take several minutes or hours, and the user can leave the page while it runs. From then on, Claude checks for new commits and scans continuously for vulnerabilities. Claude Security is a beta feature for Claude Enterprise accounts.